**Prospecting and campaign results in Claude**

Advisors who want to see campaign results broken out by channel and by sequence step can bring those results into Claude. They can also upload new prospect lists directly in Claude or enrich lists from their CRM. These abilities come from the connector for FINNY, the growth and prospecting platform, which Anthropic lists among the new connectors in Claude for Financial Advisors.